Making a Claude API key persist across terminal sessions on macOS or Linux, so that the Claude Platform `ant` CLI finds it each time, means writing it into the shell's startup file and loading that file. In zsh:

```bash
echo 'export ANTHROPIC_API_KEY=sk-ant-api03-...' >> ~/.zshrc
source ~/.zshrc
```

The first command appends the export of `ANTHROPIC_API_KEY`, and the second applies it. The file to use depends on the shell: `~/.zshrc` for zsh and `~/.bashrc` for bash.